Customers of a genealogy service buy extra research credit when their family-tree agent runs out of money partway through. The developer has written a three-step handler: raise the limit, wait, then send the agent a "carry on" prompt.

On Claude Managed Agents (beta), the first step is enough. A session that hits its session budget, a hard cap on cost at public list rates, pauses and goes idle. A session update that changes or removes the budget brings it back: once the update is accepted, the work that the budget paused resumes automatically, with nothing more required from the client. For every workflow run that the budget paused, a `workflow_run.status_running` event follows, which the service can use to refresh its progress display.

A run paused by a `user.interrupt` is different. It stays paused until a `user.message` asks the agent to continue its runs.